A skill's `scripts/` directory holds executable code, such as Python or Bash, according to the skill-development skill in Anthropic's plugin-dev toolkit for Claude Code plugins. It is one of the optional bundled-resource directories. The guidance names two conditions for including it: the same code is being rewritten repeatedly, or deterministic reliability is needed. As an illustration, it gives `scripts/rotate_pdf.py`, a script for PDF rotation tasks.